Catching up on a missed standup, clipping the moment a customer describes an onboarding problem, and getting a report of the top objections across a quarter's sales calls are examples of what a user might ask Claude to do with meeting records. Others are preparing for a call from past meetings and Slack threads, and listing every feature request in a month's customer calls along with who asked. All of these come from the suggested prompts in the listing for the Fireflies connector.